**Is the system prompt limited to a plain string?**

*My prompt is huge and lives in a file. On another project I'd like Claude Code's own prompt plus a few lines of mine. I thought the Python Agent SDK only took strings.*

A string is one of four forms that `system_prompt` in `ClaudeAgentOptions` accepts (default `None`):

- A string sets a custom prompt.
- `{"type": "preset", "preset": "claude_code"}` uses Claude Code's system prompt, with an optional `"append"`.
- `{"type": "custom", "prompt": "..."}` sets a custom prompt that can also set `"snapshot"`.
- `{"type": "file", "path": "..."}` loads a large prompt from disk.

The file form fits your first project, and the preset with `"append"` fits the second.

```python
from claude_agent_sdk import ClaudeAgentOptions

options = ClaudeAgentOptions(
    system_prompt={"type": "file", "path": "prompts/system.txt"},
)
```